**My HTTP client has no AWS request signing. Am I locked out of `bedrock-mantle`?**

*It can set headers and that's about it.*

No. Claude in Amazon Bedrock accepts a bearer token, which lets you call the `bedrock-mantle` endpoint without signing requests with AWS credentials. AWS's name for this token is an Amazon Bedrock API key, so look for that term in AWS material. Software that can't sign requests, like your client, is the case that it exists for.

Treat it as a fallback for that client only. AWS recommends signing with temporary AWS credentials whenever possible, which makes bearer tokens the least preferred of the three authentication paths, behind the Bedrock service role and IAM assumed roles.